`diligence-issue-extraction`, a skill in the corporate-legal plugin of Anthropic's claude-for-legal repository, calls itself the "judgment layer" and states that it does not replace bulk AI review. If the practice configuration shows that Luminance or Kira is in use, the skill passes bulk contract review and high-volume clause extraction to the `ai-tool-handoff` skill. It keeps the nuanced documents for itself: side letters, amendments, and anything else the AI review tool struggles with.